An English teacher searches his district's AI policy for an answer on whether students may brainstorm personal essays with AI, and finds nothing either way. He had hoped a rule would settle it. The Claude Academy course AI Fluency for K-12 Educators addresses this gap in its lesson on ethics and responsible AI use. It teaches that using AI responsibly isn't just about following rules; it takes pedagogical and ethical judgment in the gray areas where policy gives no clear answer. The course tells educators to expect such gray areas and gives them an exercise to prepare: name the concerns that matter most, then turn them into commitments they can keep. The teacher can weigh the essay question against those commitments when the policy is silent.